A Jupyter notebook or Python script that the prompt does not explicitly list is outside the review that Claude is asked to perform in the Claude Cookbooks repository, anthropics/claude-cookbooks. Two actions are ruled out: searching for additional files and reviewing them. This limit is marked **IMPORTANT** and opens the instructions of the `notebook-review` command, defined in `.claude/commands/notebook-review.md`.